**No active tab, and no warning from the SDK**

A browser driver might report its tabs with none marked active, and the SDK won't always notice. It will never notice a duplicated tab ID or a tab count outside the rules. The Claude API does enforce all three rules and rejects the offending report. Drivers for Claude's beta browser toolset therefore have to get the tabs right in the code that produces the state report, which is the `_browser_state` method in the Python SDK and `browserState` in the TypeScript SDK.